**`ttlMs`**

`ttlMs` is a required number in `DiscoverResult`, the result of the Model Context Protocol (MCP) `server/discover` request in specification version 2026-07-28. It is a hint from the server saying how long the client MAY cache the response before re-fetching it. The unit is milliseconds, and the semantics are analogous to max-age in HTTP Cache-Control. This value allows caching for 3600000 milliseconds, which is one hour:

```json
"ttlMs": 3600000
```